**How to find the minimum Anthropic TypeScript SDK version for an agent**

An agent written in TypeScript usually depends on several features of anthropic-sdk-typescript at once. List them, look up the release that added each, and keep the highest number.

**Step 1: Decide what runs the agent.** The SDK's toolRunner helpers were added in 0.63.0 (2025-09-17). They gained custom header support in 0.64.0 (2025-09-26) and AbortSignal support in 0.84.0 (2026-04-07). Claude Managed Agents support came separately, in 0.86.0 (2026-04-08).

**Step 2: List the tools.** Web search was added in 0.50.0 (2025-05-09). The text editor has two versions here: `text_editor_20250429` in 0.53.0 (2025-06-04) and `text_editor_20250728` in 0.58.0 (2025-08-05). The `code-execution-2025-08-26` tool arrived in 0.61.0 (2025-09-02), and `web_fetch_20250910` in 0.62.0 (2025-09-10). The advisor tool entered as a beta in 0.87.0 (2026-04-09).

**Step 3: Add skills, MCP and memory.** Agent skills support dates from 0.67.0 (2025-10-16). Helper functions for the MCP (Model Context Protocol) SDK date from 0.72.0 (2026-01-29). Version 0.79.0 (2026-03-16) added filesystem memory tools and also made the thinking display setting generally available.

**Step 4: Take the maximum.** An agent that uses toolRunner with custom headers, `web_fetch_20250910` and agent skills compares 0.64.0, 0.62.0 and 0.67.0, so its minimum is 0.67.0. Filesystem memory tools would raise the minimum to 0.79.0, an AbortSignal on the tool runner to 0.84.0, and the beta advisor tool to 0.87.0.